# Troubleshooting: Cowork and the "HIPAA configured" label in Claude Desktop

These entries are for Claude Enterprise organizations whose Primary Owner has just applied a HIPAA configuration, either the unified one or the earlier one for Claude Code (local mode) and Cowork (local mode).

**Cowork is no longer available.** Applying the HIPAA configuration can turn Cowork off for the whole organization. Ask an Owner to visit **Organization settings > Cowork** (claude.ai/admin-settings/cowork) and check that **Enable for your organization** is on.

**The title bar shows no label.** First quit Claude Desktop and reopen it, then open the account menu, where **HIPAA configured** should appear. The title bar repeats the label for members without unified Claude, and Mac users have to open the sidebar to see it there.

**The label is there, but nobody knows which configuration is applied.** Claude Desktop shows the same **HIPAA configured** text for the unified configuration and for the earlier (local mode) one, so the label leaves this question open. An Owner can answer it at **Organization settings > Data and privacy** (claude.ai/admin-settings/data-privacy-controls). A row named **Unified HIPAA configuration** with a check mark confirms the unified configuration.

**The Unified HIPAA configuration row is missing.** Its absence proves nothing, because an organization can have the unified configuration without the row showing. Ask your Anthropic account team which configuration you have. Organizations without an account team can ask Anthropic Support at support.claude.com.